**Which agent session produced this flagged message?**

On Claude Platform, a message listed in a Safety Case can come from a session on Anthropic's Claude Managed Agents service. Start with a message read in the Safety Cases API, which is in beta: the session's ID sits in `details.content`, and you extract it just as you would from a Transcript file. For some of those sessions, the read fails with a 404 error. In that situation, open the workspace's Case bucket and get the ID from the message's Transcript file.